**Q: How do I get a Claude Code hook to launch a `.ps1` file on Windows, and what are those flags for?**

Set `command` to `powershell.exe` and pass the script path in `args`:

```json
{
  "type": "command",
  "command": "powershell.exe",
  "args": [
    "-NoProfile",
    "-ExecutionPolicy",
    "Bypass",
    "-File",
    "${CLAUDE_PROJECT_DIR}/.claude/hooks/block-rm.ps1"
  ]
}
```

`-NoProfile` keeps PowerShell from loading your profile, which makes the hook start quickly. `-ExecutionPolicy Bypass` allows PowerShell to run the local script file, with one exception: Group Policy can still block it. If the hook is a `PreToolUse` guard and you want the tool call denied when the script can't run, set `onFailure` to `"block"` on the handler.